Leila teaches an evening programming class, and half of her students have build files that differ in small ways, so their Kotlin chatbots for Claude fail with different errors. She wants one known configuration and one command that confirms it works.

For the Kotlin client in the Model Context Protocol (MCP) "Build an MCP client" tutorial, `build.gradle.kts` applies three plugins: the Kotlin JVM plugin at 2.3.20, `com.gradleup.shadow` at 8.3.9, and `application`. It names `MainKt` as the main class.

```kotlin
plugins {
    kotlin("jvm") version "2.3.20"
    id("com.gradleup.shadow") version "8.3.9"
    application
}

application {
    mainClass.set("MainKt")
}
```

These blocks sit in the same file as the repository and dependency declarations. Once the file is complete, each student, working on JDK 17 or higher, verifies the setup with:

```bash
./gradlew build
```